**Q: I assumed I'd need my own while loop that checks for tool requests, runs them and sends the results back. Do I write that with the Claude Agent SDK?**

You don't. Once tools are configured, the SDK runs that cycle, called the agentic loop, for you. You write the tools and the SDK handles orchestration. The loop works like this:

1. The model sees the tools in its context.
2. It decides which to call and with what arguments.
3. The SDK executes them.
4. The results go back to the model.
5. This repeats until the model has what it needs, and then it writes its answer.

Stage 1 of the Python guided demo in Anthropic's agent-sdk-workshop repository shows it with `claude-sonnet-4-6` gathering company data before writing a briefing.